**Which kind of key do I need to list our Claude Enterprise connectors? Our security team has a Compliance Access Key and wonders if that will do.**

It can, under one condition. The List Connectors endpoint (`GET /v1/organizations/connectors`, in the beta Claude Connectors API for Claude Enterprise) takes either of these credentials:

- an Admin API key that holds the `read:connectors` scope or the `read:org_audit` scope;
- a Compliance Access Key that holds the `read:compliance_org_data` scope.

The `read:compliance_org_data` scope is honored only while the Compliance API is enabled. If it is off, your team needs an Admin API key with one of the first two scopes instead. Whichever key you send, include the `anthropic-beta: ce-connectors-2026-09-16` header.